**I installed a plugin in Claude that came with a few skills. Where do I control those? I expected to flip them like my other skills.**

Skills that come inside a plugin follow the plugin: they turn on when the plugin is on and turn off when it's off. In the Claude apps, you manage them from the plugin's own page, which you reach through your plugins list at claude.ai/customize/plugins/yours. A skill that's part of an installed plugin also can't be removed the way other skills in your list can.